Three questions sort out a Claude API call that fails while selecting a workspace. Was the workspace ID malformed, or absent although the Developer API key is scoped to the organization? That produces a 400 `invalid_request_error`. Can the key reach the workspace at all? If it can't, the reply is a 404 `not_found_error`. Does the key's owner hold a role there that permits this request? When the role falls short, the API sends a 403 `permission_error`. All of these responses trace back to the `anthropic-workspace-id` request header.